**Where did `input.action` go? My dispatcher finds nothing on browser calls**

*I adapted code from the older `computer_20251124` tool, which reads the action from `input.action`.*

The browser toolset (`browser_toolset_20260801`) on the Claude API puts the action in the block's `name`. Claude calls member tools, for example `navigate`, `read_page`, `left_click`, `type` and `screenshot`, and every call is its own `tool_use` block. An abbreviated one:

```json
{"type": "tool_use", "name": "left_click", "toolset_name": "browser", "input": {...}}
```

`"toolset_name": "browser"` marks the call as belonging to the browser toolset, and `input` holds only that member tool's parameters. Dispatch on `name`. A turn often contains several of these blocks, so iterate over all of them instead of reading only the first.